**Briefing: Claude Code Inside Pendo**

**Subject.** This briefing covers how Pendo, a product analytics and AI tools company, uses Claude Code internally. All statements come from Zain Lakhani, Pendo's Chief AI Officer, speaking in Anthropic's customer Q&A with the company.

**Reach.** Every Pendo engineer is on Claude Code, Lakhani said, but use "goes well beyond engineering." The company arranged things so that everyone can code inside Claude Code through a virtual desktop.

**Skills.** Employees receive an in-house package of skills that Pendo distributes. Lakhani named finance skills and Excel skills as examples. The package has mixed origins: some of the skills come from the public library and some are custom.

**Everyday work.** Two teams outside engineering were singled out, finance and people analytics. Lakhani said they use Claude Code for everyday work, and he listed three activities:

- querying financial data
- building board memos
- creating dashboards

**Output quality.** Pendo's own finding, as Lakhani reported it, was that Claude Code produces higher fidelity outputs than alternatives for presentations and internal tools.

**Durability.** The web pages and dashboards that employees build get deployed and shared internally. Lakhani distinguished them from throwaway work: "These aren't one-off analyses. They stick around."